On a freshly installed iOS or macOS app, the first use of Claude begins with a challenge that the app asks Anthropic to provide. Apple's `DCAppAttestService` then attests the device, and once that attestation is verified, the app trades it for an access token with a short life. The sequence shows Anthropic that this copy is an unmodified, genuine build of the app the developer registered. It is the App Attest flow for the Claude API, run automatically by the Claude for Foundation Models Swift package (in beta, OS 27 betas required).